Members of an amateur astronomy club upload telescope photos with descriptions. The club's webmaster wants one Python helper that accepts a pile of descriptions plus a list of forbidden topics and hands back something ready to loop over.

Anthropic's `batch_moderate_messages` function for the Claude API has that outline, and it is meant for cases where real-time moderation isn't necessary. It takes two arguments: `messages`, the texts to evaluate, and `unsafe_categories`, the names of the unsafe content categories. From them it builds a single `assessment_prompt`, sends one API call to `claude-haiku-4-5-20251001` covering the entire batch, and returns Claude's JSON assessment already parsed by `json.loads`.

```python
response_obj = batch_moderate_messages(user_comments, unsafe_categories)
```

Here `user_comments` would be the photo descriptions. The returned `response_obj` has a `"violations"` array that lists the messages containing violations.